The rules for a valid response file are your checklist when a Safety Case in Enterprise Frontier Safeguards (beta) won't close. A Safety Case is Anthropic's request to investigate messages, and the response file reports your findings. If `status.type` in the Safety Case file is still `open` a day after your write, compare your file with the rules and replace it. Among them: the name matches `case_id`, the fields `schema_version`, `case_id`, `submitted_at`, and `determination` are present, no unknown field appears, and the file is plain JSON of at most 256 kB.